The Meeting SDK Web reference in the partner-built Zoom plugin, part of Anthropic's knowledge-work-plugins repository, gives three best practices for tracking IDs, which identify users across sessions when they join Zoom meetings from an application. First, use consistent IDs across sessions. Second, don't include sensitive data in tracking IDs. Third, document the tracking ID schema.